**My team uses Claude Models on Google Cloud (Anthropic managed). I mostly chat in the terminal but also have a few one-shot scripts. How do I turn on Claude Code's fast mode for each?**

For interactive work, run `/fast` in every session. If your current model has no fast mode on this provider, the command moves you to Opus 5.5.

For scripts in non-interactive mode, give `--model` a supported model (Opus 5.5 or later, or Fable 5.2) and put fast mode in `--settings`:

```bash
claude -p "Summarize this project" --model claude-opus-5-5 --settings '{"fastMode": true}'
```

Fast mode lowers latency and costs more per token. It needs Claude Code v2.1.352 or later here, or v2.1.354 or later for Opus 5.6. A `"fastMode": true` entry saved in user, project, local, or managed settings is ignored on this provider.